Leon manages IT for an architecture firm that runs a third-party (3P) deployment of Claude Desktop. Usage kept climbing because staff had set up recurring jobs and forgotten about them. He had been emailing people one by one, asking them to delete the jobs.

A single key handles this. Claude Desktop v2.110.0 (2026-09-15) added `scheduledTasksEnabled` for 3P deployments, and setting it to `false` turns off scheduled tasks in both Cowork and Code. Three things follow: the Scheduled page is hidden, existing tasks stop running, and Claude can no longer schedule new work. Because existing tasks stop too, Leon should warn anyone who depends on a recurring job before he sets `scheduledTasksEnabled` to `false` in the deployment's configuration.